**Identifying the kind of app behind an Inference hooks frame**

A user on a phone's browser is reported to the AI security server as `"web"`, while an app on a phone or tablet is `"mobile"`. Desktop apps are `"desktop"`, command-line tools are `"cli"`, and code editor extensions are `"ide"`. An unknown app, or one outside those kinds, yields `null` or no value. For file frames the app described is the uploader. For prompt and tool call frames it is normally whichever app sent the user's most recent message. Inference hooks, available only to Claude Enterprise organizations, report this in `source.client`.